`ant auth login` with a named profile also makes that profile the active one in Anthropic's `ant` CLI for the Claude API. A privileged login, such as one for `org:admin`, therefore leaves the privileged profile active. Before logging in, run `ant profile list`, which marks the active profile with `*`. Afterwards, run `ant profile activate <profile>` with the marked name. If none was marked, or the privileged profile was, activate another profile from that list.